**Decision guide: where to put a Claude Code setting that the project file rejects**

Claude Code reads an `env` block of environment variables from user settings (`~/.claude/settings.json`), project settings (`.claude/settings.json`), local settings (`.claude/settings.local.json`), managed settings, and a `--settings` file. Not every variable is accepted everywhere. Find your goal below.

**You want screen reader mode.** Set `CLAUDE_AX_SCREEN_READER` in your shell, user settings, or managed settings. Project and local settings can't set it, nor any other variable that starts with `CLAUDE_AX_`, such as `CLAUDE_AX_STARTUP_QUIET_MS`.

**You want to change dialog or input handling.** The same three places work, and the two repository files don't, for `CLAUDE_CODE_USER_DIALOG_TIMEOUT_MS` (the timer on an unanswered dialog), `CLAUDE_CODE_DISABLE_ATTACHMENTS` (no attachment processing), and `CLAUDE_CODE_DISABLE_FILE_MENTIONS` (no expansion of `@` mentions of files and directories).

**You want Code Mode on.** Use `CLAUDE_CODE_EXPERIMENTAL_CODE_MODE` from your shell, user settings, or a `--settings` file. Managed, project, and local settings can't turn it on.

```json ~/.claude/settings.json
{
  "env": {
    "CLAUDE_CODE_EXPERIMENTAL_CODE_MODE": "1"
  }
}
```

If managed settings contain a `1`, Claude Code ignores a `1` in your shell, so put your own `1` in user settings as shown.

**You want Code Mode off.** A `0` in the shell, user settings, a `--settings` file, or managed settings keeps it off, whatever is set elsewhere.

**You want to name a Project.** In a settings file, use the `attributionProject` key. The variable `CLAUDE_CODE_ATTRIBUTION_PROJECT` is read from the launch environment only and is ignored in every file's `env`; this requires v2.1.305 or later.